**Moving Zoom whiteboards into and out of projects**

Whiteboards are moved to a Zoom project with a `POST` request, the operation identified as `Movewhiteboardstoproject`. Taking whiteboards out of a project uses `DELETE` instead, under the operation ID `Removewhiteboardsfromaproject`. Only the HTTP method differs between the two, since the Zoom plugin's reference for the Zoom Whiteboard API shows both at the same path, `/whiteboards/projects/{projectId}/whiteboards`.